Three of Claude Academy's AI Fluency courses address particular professions. "AI Fluency for builders" (9 lessons, 1 quiz, 3 hours) is about gaining impact and efficiency while owning the full arc from problem to shipped solution. "AI Fluency for creative work" (8 lessons, 1 quiz, 5 hours) helps creative professionals make intentional, analysis-driven decisions about AI in their practice. "AI Fluency for Scientists (beta)" is a structured program of 40 lessons over 3 hours, and it is labeled beta.